**Diagnosing 403 `user_profile_billing_not_authorized`: a decision guide**

In Claude Platform OAuth linked billing (beta), a connection ties a customer's Claude organization to one of your user profiles. This `403` says that no connection allows your request to bill the profile it names. Since the response omits the reason, ask these questions in order.

**1. Is the request itself right?** It must name the profile that this customer linked. It must also authenticate either as the operator service account of the app they linked through or with that connection's access token. A service account from another of your apps gets this error if the customer hasn't linked through that other app. Fix the request, because a new connection won't help.

**2. Does the connection status read `not_connected`?** Then the customer hasn't linked through this app. A link made only through a different app of yours, such as a separate test app, doesn't carry over.

**3. Does it read `disconnected`?** The connection has ended. The User profiles page shows the profile as **Unlinked**, and `last_revoked_reason.type` in the status gives the reason.

In cases 2 and 3, a request can bill only you, with `bill_to: "self"`, until the customer links.

**4. Does it read `connected`?** Consider timing and tokens:

- A new connection normally works immediately but can take about 10 seconds after the code exchange. Wait out those seconds, then send the request once more.
- A customer's access token is valid only for the connection that issued it. If the customer relinked, switch to the new connection's token.
- If neither applies, send a refused request's ID to Anthropic support or your Anthropic account team.

When nothing here fits, check the causes of `user_profile_not_billable`. A request that matches causes of both codes can get either one.